For a hardware inventory, help-desk lead Aisha wants to pull the equipment in each meeting room and then fetch details about it. She expects a permission named after device details and cannot find one.

The answer is in `granular-scopes.md`, the file in the partner-built Zoom plugin (in Anthropic's knowledge-work-plugins repository) that maps Zoom API endpoints to granular OAuth scopes, or per-endpoint permission strings. List Zoom Room devices is listed with two scopes:

```
zoom_rooms:read:list_devices:admin
zoom_rooms:read:list_devices:master
```

Get device information is listed with only one:

```
zoom_rooms:read:device_profile:admin
```

That string is the same admin scope that the Get a device profile endpoint uses, which explains why Aisha's search by name came up empty. The reference shows no `:master` form for Get device information, although Get a device profile does have one.